When a user wants a status report on XO Medtech campaigns, the questions are how far outreach has progressed, which items are overdue, which contacts replied and what the next step should be. The XO Medtech plugin for Claude answers these in one summary, for one campaign or for every campaign, through its `campaign-health-check` skill.